Unix-socket blocking for sandboxed commands was restored in Claude Code on Linux with the April 4, 2026 release, version 2.1.92. The change covered npm builds and native builds alike, because both began to include the same helper for the Linux sandbox. That helper is called `apply-seccomp`.